"Last-frame-as-first-frame continuation", starting a video segment from the final frame of the previous one, is rejected by the QuickDesign UGC video pipeline. Extracting that frame as a PNG is a re-encode that degrades color and sharpness, and Seedance 2.0 i2v (image-to-video, `seedance-2.0-i2v`) then renders new video on top of it, compounding the loss. The pipeline document recommends an angle-shifted reference image made with nano-banana-2 instead.